**Q: Our internal API maps callers to accounts by email. We planned to read the email out of the session token from our Claude Code self-hosted environment and reject requests that lack one. Every session has one, right?**

No, and rejecting on a missing email would block legitimate sessions. In the `CLAUDE_CODE_SESSION_ACCESS_TOKEN` JWT, `act.email` holds the creating user's address only when one was recorded at session creation. Sessions created by your organization's service identity omit it, and a user's session dispatched from the CLI can lack it too.

Key identity on `act.sub`, which is `user:<id>` or `agent:<id>`, and don't require the email. If you need an address, read `act.email` when it's present. This applies to self-hosted environments, currently in public beta on Team and Enterprise plans.